To save a request to IT, a developer at an event-catering company reuses an existing admin key that carries only `read:org_audit` for a job that dry-runs plugin repositories against Claude Enterprise. The key cannot make the call.

The Plugins API's two validation endpoints, `validate_repository` and `validate_archive` (both under `POST /v1/organizations/plugin_marketplaces/`), require `read:plugins` or `write:plugins`. A key limited to `read:org_audit` or `read:compliance_org_data` is not sufficient. Since either plugin scope works, an Enterprise Admin API key with `read:plugins` is enough for a job that only validates.

The job also needs pacing. Every validation counts as a read, and the two endpoints share an extra limit of 10 validations a minute for each organization. Seven repository checks plus three archive checks use up that minute's allowance, so alternating between the endpoints does not add capacity.